Six customer emails, pasted in by hand, all came back correctly labeled, so a developer at an eyeglasses retailer wants to switch on automatic sorting tomorrow. Spot checks like these say little about a ticket routing prompt for Claude. How well the prompt works is hard to know until it is deployed in a test production setting and evaluations are run against it.

On the Claude API, the path is to wrap the classification call (here to Claude Haiku 5.5, `claude-haiku-5-5`) in a function, deploy it in the test setting, and run prepared test cases through it. Expect to revise the prompt, since prompts often need testing and optimization before production. Judge readiness against success criteria and thresholds set beforehand, for example 95 percent accuracy out of 100 tests and a 50 percent average reduction in cost per classification from the current routing method.